# Briefing: how the change-request skill handles communication

**Subject:** the `/change-request` skill of the Operations plugin, published by Anthropic in `anthropics/knowledge-work-plugins`. The skill drafts change management requests, and communication appears in its principles, its planning stage, its output template and its tips.

**Principles.** The skill lists five rules for telling people about a change:

- Give the why ahead of the what.
- Communicate early and often.
- Use more than one channel.
- Acknowledge what is being lost, not just what is being gained.
- Offer a clear path for questions and concerns.

**Planning.** In the Plan stage of the skill's framework, the communication plan answers who, what, when and how. It sits beside a training plan (the skills needed and how to deliver them), a support plan (help desk, champions, FAQs) and a timeline with milestones.

**Template.** The finished request records messaging in this table:

```markdown
### Communication Plan
| Audience | Message | Channel | Timing |
|---|---|---|---|
| [Who] | [What to tell them] | [How] | [When] |
```

Two other tables assign responsibility. The Implementation Plan lists each step with its owner, timeline and dependencies, and Approvals Required lists each approver with a role and a status.

**Tips.** The skill recommends early communication on the grounds that surprises create resistance and previews create buy-in. It also asks for specific impact statements, accepting "200 users in the billing team" and rejecting "Everyone", and for a rollback plan in every case, however confident the requester is.